A subtitle studio sends the Claude API one line of instructions and then a fresh episode script to translate, thousands of times a month. No script is ever sent twice. The lead developer expects a big discount for repeated input and is puzzled when the estimate comes out tiny.

The estimate is right. Prompt caching reprices a prefix, meaning input that is shared across requests and byte-stable, identical each time. Here only the single instruction line qualifies. Each script is unique per-request payload, which can never cache, so almost none of the input spend is eligible. The same small ceiling appears on a workload that is already well cached, because the saving has mostly been collected. The studio should report the caching ceiling as small and size other levers, such as batch processing for scripts nobody is waiting on.